**A million tokens of context sounds huge, but how many words is that on Claude? I've seen two very different numbers.**

The two numbers come from two tokenizers. The current Claude tokenizer, which arrived with Claude Opus 4.7, fits roughly 555k words, or about 2.5M Unicode characters, into 1M tokens. Models released before Claude Opus 4.7 fit about 750k words into 1M tokens.

A 600,000-word collection shows why this matters: it falls under the older estimate of 750k words but exceeds the current estimate of 555k. An estimate taken from an earlier model such as Claude Opus 4.5 therefore overstates how much text fits on the current tokenizer. All of these figures are approximations.